**Q: My `claude -p` resume failed with a worktree `Error:` and a long explanation at the end. Do non-interactive errors have their own set of fixes?**

They don't. The refusal ending embedded in each non-interactive Claude Code worktree-resume error, including in the Agent SDK, is shared with the interactive resume notices. It maps to the same recovery as the endings of `Refusing to use <path> as an isolation worktree` errors. For example:

- `Run the resume from the project checkout`: launch from the main checkout.
- `it cannot be resumed or re-entered`: recreate the worktree; its work remains on disk.
- `it contains the protected checkout`: change the worktree path, and don't delete the directory.

Some endings occur only in resume messages.